Thinking, a stable Claude Platform feature, puts a reasoning step ahead of Claude's answer: the model works through the problem and then replies. The developer chooses how much of that reasoning is shown. Supported models include Claude Opus 5.6, Claude Sonnet 5.6 and Claude Haiku 5.5, and the feature is available on the Claude API, Amazon Bedrock and Microsoft Foundry, among other platforms. With adaptive thinking, Claude reasons when the request calls for it, so a given response may contain no thinking block at all.